Intuit observed an increased conversion rate for successful federal tax filings after it powered its federal tax explanations with Claude. The rate concerns federal filings that customers completed. Anthropic's case study of Intuit reports the increase, alongside higher helpfulness ratings, and calls it "a win-win for customers and Intuit." The explanations are part of TurboTax, Intuit's flagship product.